An engineer on a translation-workflow product wants a script that resolves linking conflicts without human help: read the conflicting profile from the error, look up its organization, and clean up. She can't find either piece of information.

Claude Platform OAuth linked billing, which is in beta on the Claude API, doesn't provide them. The `user_profile_already_linked` error doesn't name the user profile that holds the connection, the record tying a customer's Claude organization to a profile. Anthropic also doesn't show which organization a profile is linked to.

A conversation has to fill that gap. When the description starts `This organization already has an active connection`, she checks the User profiles page (https://platform.claude.com/customers/user-profiles) for another profile of that customer marked **Linked**. She then confirms with the customer that the linked organization is theirs before billing through that profile or unlinking it.